**My script pipes `claude mcp list`, and a server from `.mcp.json` shows `⏸ Pending approval`. Did Claude Code change something?**

It did, in version 2.1.154. Previously `claude mcp list` and `claude mcp get` auto-approved and connected to unapproved `.mcp.json` servers when their output was piped. From that release they display such servers as `⏸ Pending approval` and leave them unapproved. A second MCP change in 2.1.154 concerns stdio servers, which Claude Code runs as subprocesses. Those subprocesses began receiving two variables in their environment, `CLAUDE_CODE_SESSION_ID` and `CLAUDECODE=1`.